After a hook is added by hand to a settings file such as `~/.claude/settings.json` in the middle of a Claude Code session, the change is normally detected on its own, because a file watcher monitors for it. To see what is configured, open the hooks browser, which organizes hooks by the event they are attached to. The command that opens it is `/hooks`.